Headers on an Inference hooks request depend partly on how the Claude Enterprise organization is set up. Three are always present when Anthropic calls the AI security server for a verdict: `Content-Type: application/json`, `User-Agent: anthropic-dlp/1`, and `Accept-Encoding: identity`. Custom request headers join them if the administrator configured any. The `webhook-*` signature headers are added once the organization has a signing secret. Only Claude Enterprise organizations have access to the feature.